# Worked Example: Bringing a Zoom Team Chat Bot's Webhook Online

This walkthrough follows a developer connecting a weather chatbot to Zoom Team Chat, applying the advice in the webhook guide of the Zoom plugin for Claude (anthropics/knowledge-work-plugins). Webhooks are the POST requests that Zoom sends to the bot's endpoint when an event happens.

The developer starts the server and visits `/webhook` in a browser, which displays "Cannot GET /webhook". Nothing is broken. The guide explains that a browser makes a GET request while the webhook expects POST, so the endpoint should be exercised with a POST request or from Zoom.

After the URL is saved in Zoom Marketplace, Zoom validates it successfully. That is the first of the guide's four signs of a working webhook. The developer adds the bot, and `bot_installed` fires, which is the second sign.

Later the server moves to a different address, and typing "/weather San Francisco" produces no request. The guide traces receiving no webhooks to a wrong endpoint URL, so the developer corrects the URL in Zoom Marketplace to match the server. The slash command now fires `bot_notification`, the third sign.

One problem remains: the handler waits on a slow call before replying, and the webhooks time out. The guide's fix for a slow response is to return status 200 immediately and process the event asynchronously. With that change in place, the developer clicks a button in a chatbot message, and `interactive_message_actions` arrives, completing the fourth sign.